The `/v1/user_profiles` endpoints on the Claude API, which register end customers for request attribution, accept either a Developer API key or a token with the `workspace:developer` scope. The credential must come from a person or service account whose role is developer or higher. Admin API keys are not accepted, as user profiles are a separate API from the Admin API.